Close adherence to style instructions has a cost on Claude Fable 5.2: give it a rigid rule like "one instruction per sentence, in 20 words or fewer" and its text can come out choppy. A team whose system prompt still holds such rules from an earlier model should decide which ones it still needs and remove the rest. Do that cleanup ahead of adding Anthropic's "Communicating clearly" block, the suggested system prompt text for making final reports and handoffs easy to follow.